**Q: Before I install Claude for Manufacturing, am I right that one of the things it includes sends data out to another service?**

A: Yes. The Claude for Manufacturing plugin includes a Fusion connection, and the plugin's listing on the claude.com marketplace labels it "Sends data to another service." The Fusion entry appears under "What's included," alongside skills such as breakdown-diagnosis and daily-production-report. Autodesk Fusion is one of the four systems that the plugin works with once they are connected. The other three are Microsoft 365, Oracle NetSuite and Infor M3.